Halfway through connecting Claude to her agency's Slack, Renée gets pulled into a client call. She had already linked the workspace and had ticked several channels on the final screen when she closed her laptop. The next morning she isn't sure what survived.

Claude Tag setup, which an Owner on a Team or Enterprise plan runs to put Claude in Slack channels, can be picked up again. Because Renée left after pairing the workspace, `claude.ai/admin-settings/claude-tag` shows **Resume setup**, and clicking it continues from the next step. She doesn't have to pair again.

Her channel selections are gone, though. Choices on the launch step, where the Owner adds Claude to channels and turns Claude Tag on, are saved only when **Launch Claude Tag** is clicked. Renée selects the channels again and clicks that button in the same sitting.